`maxTokens` versus `max_tokens` is a distinction to keep in mind with the Anthropic PHP SDK: the first is the named parameter of a method such as `$client->messages->create(...)`, and the second is how the Claude API spells it, which is the form the extra request options expect. Adding one nested value to a documented body parameter this way does not produce a merge. The extra value overwrites the entire parameter and everything nested in it. The option with this behavior is `extraBodyParams`, set in `RequestOptions::with()`.